The inventory assistant for a chain of bike shops reaches Claude through the company's cloud platform account. Its developer claimed the monthly API credits from the company's Claude Team plan, yet the cloud bill hasn't dropped and the credit balance sits untouched.

The credits included with Claude Max, Ultra, and Team plans are usable only on the Claude Platform. They aren't available on any cloud platform, and using the Claude Console with that platform doesn't change this.

Four products draw on them: the Claude API, Claude Managed Agents, the Claude Agent SDK, and the playground in the Claude Console. To spend the credits, the developer has to run the assistant on a covered product, such as the Claude API, in the linked Console organization. Two other costs also stay outside the credits: Claude Code and extra usage in the Claude apps.